An events coordinator asks her company's assistant about a venue, and it crashes. The developer finds that the room lookup and the catering lookup both succeeded, but the transit lookup threw an error that ended the program.

This risk comes with parallel tool use in the Messages API, where one Claude response requests several tools and the code runs them at once. One call can fail while the others succeed. If the code raises an exception and nothing catches it, the loop stops, and the good results are lost with it.

The developer should catch the exception and send the failure back to Claude as a result. That is an ordinary `tool_result` block with the error message as its content, plus `is_error: true`. It travels in the same user message as the two successful results, so one bad tool call doesn't stop the loop.